**Is there a Claude Code plugin for working with SAP HANA databases, and does it handle on-prem?**

Yes on both counts. The Claude marketplace lists a plugin called SAP HANA CLI, at claude.com/marketplace/plugins/sap-hana-cli. It brings more than 150 SAP HANA database tools directly into Claude Code, and it does so through the Model Context Protocol (MCP). The plugin is meant for SAP HANA Cloud and for on-premise SAP HANA databases alike, so a team running HANA on its own servers is covered as well as one using the cloud service. Its short description sums up the tool set as query, import/export, profile, compare, backup and monitor.